Deciding whether to serve an open-weight or fine-tuned large language model online can fall to a startup whose every GPU replica is paid from a fixed cost ceiling and which cannot make a multi-year capacity commitment. The AWS Startups Solution Architecture plugin for Claude addresses that decision, under those conditions, with its `self-hosted-llm-serving` skill.